**Experienced with single-agent sessions, new to multiagent. What makes a given agent in the session authenticate to an MCP server with my vault's token?**

Its own definition has to declare the matching MCP server. In a Claude Managed Agents (beta) multiagent session, the credentials from the vaults that you pass in `vault_ids` at session creation apply to every thread in that session. An agent authenticates with those credentials when the agent's own definition declares an MCP server that matches a credential's `mcp_server_url`.

Two things go into the setup, then. Reference the vault once, on the session, and declare the MCP server in the definition of each agent that should connect to it with the stored token.